Henry Lindemann, COO of BlueFlame AI, said of the company's Claude-powered platform: "This isn't just about saving time—we're enabling analysis that was economically unfeasible before." In Anthropic's case study he also explained that clients know what they want from their data but don't always know all the questions to ask. "We help them discover both questions and answers," Lindemann said.